**Q: Our self-hosted Claude Managed Agents stack uses an extra Compose file for egress and a custom project name. How should I set up my shell for the upgrade commands?**

Export two variables in the terminal where you run Compose. `COMPOSE_FILE` must list every file that the stack uses. That means the extras plus `docker-compose.yml` itself, and `docker-compose.override.yml` if you have one. For example:

```bash
export COMPOSE_FILE=docker-compose.yml:docker-compose.egress.yml
```

Then export your custom project name as `COMPOSE_PROJECT_NAME`.

Each variable is conditional: the first is for stacks with extra Compose files, and the second is for stacks with a custom project name. In the same terminal, also run `unset ANTHROPIC_BASE_URL ANTHROPIC_API_KEY ANTHROPIC_AUTH_TOKEN`.